# Versions that recover from overload and 429 errors

When the model chosen for a scheduled task is overloaded, Claude Desktop on third-party (3P) can first try other models from the deployment's list, a behavior that requires version 20.10192.0 or later. Up to three extra attempts are also possible after a 429 from the inference provider or gateway, but not if the error points to something longer lasting, such as a daily quota or a spend limit. Older releases make no such attempts. The release that scheduled runs need for 429 retries is 20.24353.0 or later.